Two teams at a hotel chain share a generator for long staff training binders. One runs it against the Claude API from a terminal, and the other is deploying it on Amazon Bedrock. Both need cut-off output to continue.

Resumable Messages, which continue a paused turn with a resumption token, are in beta (`resumption-2026-10-08`) on both, and on Claude Platform on AWS, Claude Models on Google Cloud and Microsoft Foundry. On the Claude API, requests can take their access token from an interactive CLI sign-in, and other credentials are available too. A cloud deployment uses that platform's credentials, and the team should learn the feature's cloud platform rules first, since some of them prevent a lost token or a higher cost. On Amazon Bedrock the feature isn't available in AWS GovCloud, and on `bedrock-runtime` it works through InvokeModel only, not Converse. These checks also apply when the SDK resumes automatically.